Implementation comes before finalization for changes to the Model Context Protocol (MCP). All such changes are also meant to be reviewed thoroughly, with input from the community gathered in a systematic way and the design decisions written down for posterity. The mechanism intended to guarantee these outcomes is the Specification Enhancement Proposal process, or SEP process, as described in the governance proposal SEP-932 of 2025-07-08, a Final document that shows the design as accepted at that time.